Three customers of a warehouse-scheduling product each run on a different cloud. The product's agent has long chats, and the team wants old turns condensed everywhere without invalidating Claude's reasoning in recent ones.

Compaction with preserved thinking fits: the API writes a summary of older messages, and thinking blocks in the turns kept after it can stay valid. It is available in beta on the Claude API, Amazon Bedrock, Claude Platform on AWS, Claude Models on Google Cloud (Google managed), and Microsoft Foundry, both hosted on Anthropic and hosted on Azure.

The supported models differ by platform. The Claude API, Google Cloud and Anthropic-hosted Foundry list nine, Claude Platform on AWS lists seven, and Bedrock and Azure-hosted Foundry list four each. The team should check each deployment's model against its platform, then call the Messages API with the `compact-2026-09-04` beta header.